The `write:claude_tag` scope authorizes changes in the Claude Tag API, a beta for Claude Enterprise organizations only. Its reach includes the credentials in Claude Tag Bundles, which are the secrets that let Claude call outside services from Slack. An Enterprise Admin API key with this scope can update or delete a credential no matter how it got there, including one that a person added in claude.ai. Read-only credentials are the exception, because the API can't update or delete them. Give such keys to as few holders as possible.